A company being sued is weighing a counterclaim that code in Claude for Legal infringes its patent, and its lawyer asks what the company could lose by filing. Section 3 of the project's Individual Contributor License Agreement v2.2 sets the consequence. It applies if any entity institutes patent litigation, including a cross-claim or counterclaim in a lawsuit, against the Contributor or any other entity, alleging that the Contribution or the Work contributed to constitutes direct or contributory patent infringement. The Work means the products that Anthropic, PBC owns or manages. In that case, any patent licenses granted to that entity under the agreement for that Contribution or Work terminate as of the date the litigation is filed. The trigger is the filing date.